# A conversation about a quiet log in self-hosted Claude Managed Agents

Two engineers are investigating failed requests on a self-hosted Claude Managed Agents server that runs in Docker Compose.

**Priya:** Clients are getting `4xx` responses, and the log doesn't show the error messages.

**Tomas:** It leaves them out by default. `logging.errors`, or `CMA_LOGGING__ERRORS`, is `false` until you enable it. Once it's on, the messages of `4xx` and `5xx` responses get logged, and one of them can repeat a value the client sent.

**Priya:** What about verbosity and format?

**Tomas:** `logging.level` is the lowest level logged. It accepts `debug`, `info`, `warn`, and `error`, and we're on the default, `info`. `logging.format` takes `text`, the default, or `json`. The variables are `CMA_LOGGING__LEVEL` and `CMA_LOGGING__FORMAT`, but in Compose we edit `compose.config.yaml`:

```yaml
logging:
  format: json
  level: debug
  errors: true
```

**Priya:** The readiness probe also returned `503` earlier today.

**Tomas:** One cause is the inference provider, where model calls go, rejecting the server's credential. `health.upstream_affects_readiness` defaults to `true`, which makes readiness answer `503` for as long as the rejection lasts. Its variable is `CMA_HEALTH__UPSTREAM_AFFECTS_READINESS`.

**Priya:** How often is that credential tested?

**Tomas:** Every `60s`, unless we change `health.check_interval` (`CMA_HEALTH__CHECK_INTERVAL`). The shortest interval allowed is `5s`.

**Priya:** I've saved the file.

**Tomas:** Run `docker compose restart cma-server` from the directory that holds it, then confirm that `docker compose ps cma-server` shows `healthy`. The restart command succeeds even when the server can't start.